**Q: Our JWTs have `aud` as a list of several values. How does a Claude Platform federation rule deal with that? Do I need to list them all?**

One value is enough. The `audience` matcher in a Workload Identity Federation rule is a single string, and the JWT's `aud` claim must contain that exact string. When `aud` is an array, the check passes if any one element equals the configured value.

For example, with `audience` set to `claude-prod`, a token whose `aud` is `["internal-api", "claude-prod"]` satisfies the matcher. A token whose `aud` is `["claude-prod-eu"]` doesn't, because the element has to match exactly. Pair `audience` with `subject_prefix`, `claims` or `condition`, since Anthropic rejects a `match` block that contains `audience` alone.